The "AI governance team" starter pack is a suggested list of sources in the reg-feed-watcher source catalog, which ships in the regulatory-legal plugin of Anthropic's claude-for-legal repository. It comprises the Federal Register filtered to FTC, HHS, NIST and Commerce, NIST Cybersecurity RSS, the EU Commission Press Corner, EDPB, the OECD AI Observatory, the Council of Europe, IAPP, FPF, Artificial Lawyer, the California AG (ADMT) and the California Privacy Protection Agency (CPPA).